**Q: Agent SDK: which hook adds extra context when a prompt goes in?**

`UserPromptSubmit`. It fires when a prompt is sent, and its common use is injecting additional context into prompts.

A hook in the Claude Agent SDK is a callback that fires at a specific point in the agent loop. The events differ in timing: `PreToolUse` and `PostToolUse` surround individual tool calls, `Stop` marks the moment the agent finishes, and `UserPromptSubmit` is tied to the prompt itself. If you want information attached whenever a prompt is submitted, `UserPromptSubmit` is the event to handle. Both the Python SDK and the TypeScript SDK support it.